**What self-hosted sandboxes move, and what they leave in place**

Self-hosted sandboxes in Claude Managed Agents relocate one part of an agent's operation: tool execution, which moves to an environment the customer configures. The agent loop does not move. That loop is the part that handles orchestration, context management and error recovery, and it stays on Anthropic's infrastructure. Anthropic described this division when it announced the feature in public beta on May 19, 2026.